Kenji keeps a text file of API notes that he pastes into Claude Code whenever he works on his guitar-practice coach. The notes go stale, and he wonders what he must install to replace them.

Nothing needs installing. Claude Code ships with the `claude-api` Agent Skill, which supplies Claude with up-to-date reference material for the Messages API and Claude Managed Agents (beta). It starts in either of two ways. It activates automatically when Kenji asks Claude to help build something with the Claude API, or when his project already imports an Anthropic SDK, such as `anthropic` in Python. He can also call it directly by typing:

```text
/claude-api
```

The skill does not activate for general programming tasks, so a request to tidy the app's stylesheet won't trigger it.